Clicking "Previous" on page four of Kwame's dashboard jumps back to page one. The dashboard shows his organization's webhook endpoints from the Claude API, and he implemented the button by passing the top row's ID as `before_id`.

This is how the beta call `GET /v1/organizations/webhooks` (header `anthropic-beta: webhooks-2026-10-07`) is defined. The `before_id` query parameter takes a webhook endpoint ID as a cursor, a marker of position in the list. The response holds the first `limit` endpoints among those that precede the cursor in list order. It does not hold the `limit` endpoints directly adjacent to it. If 60 endpoints precede the cursor and `limit` is 20, Kwame gets positions 1 to 20, not 41 to 60.

The meaning of `has_more` narrows as well. When `before_id` is set, only endpoints ahead of the cursor count toward it, and those after the cursor are ignored.